**Q: Searched our whole project for `build-report-lite.mjs` and got nothing. Did `/claude-api build-eval` forget to save it?**

Nothing was forgotten. That script is the lite report builder, which turns an eval's results into `report.html`, and it belongs to the claude-api skill at `shared/evals/report/build-report-lite.mjs`. It ships with the skill, so your repository doesn't contain it by default, even after the eval's runner, inputs and grader are committed.

If you want the eval to carry its own builder, copy that one file into the committed eval directory. It is 15 KB and has no dependencies, so there is nothing else to bring along with it. With the copy in place, the eval is fully self-contained.